Starting a new beekeeping-advice chatbot, Ilse finds old sample code that hands Claude a fixed number of tokens to reason with, and she wonders whether to copy it.

That pattern is extended thinking on Claude Platform: `thinking.type` is `enabled`, and `budget_tokens` sets a fixed thinking budget. It is a deprecated setting for earlier Claude models, intended for cases where adaptive thinking isn't available. Five models support it:

- `claude-opus-4-6`
- `claude-sonnet-4-6`
- `claude-opus-4-5-20251101`
- `claude-haiku-4-5-20251001`
- `claude-mythos-preview`

A model without extended thinking rejects the setting with a 400 `invalid_request_error` that points to `thinking.type.adaptive` and `output_config.effort`. Ilse should therefore reach for `budget_tokens` only if her chosen model is on this list and adaptive thinking isn't available to her. Otherwise, adaptive thinking with effort is the path, and it is also where existing `budget_tokens` requests migrate.